An internal dashboard at a game studio shows a timeline of changes to the lore notes kept by a Claude Managed Agents writing assistant. The developer wants each row labelled as new, edited or removed, and has been comparing neighbouring rows to guess which.

No guessing is needed with Managed Agents memory stores (public beta). Each change to a memory, one text file in the store, produces an immutable snapshot called a memory version, and its `operation` field names the kind of change:

| Call | `operation` |
| --- | --- |
| `memories.create` at a new path | `"created"` |
| `memories.update` changing `content`, `path`, or both | `"modified"` |
| `memories.delete` | `"deleted"` |

A rename is an update to `path`, so it shows up as `"modified"`. The dashboard can print the field straight from a Python SDK listing:

```python
for v in client.beta.memory_stores.memory_versions.list(store.id):
    print(f"{v.id}: {v.operation}")
```